**The `local@domain` format in self-hosted Managed Agents settings**

`local@domain` is the only form that a self-hosted Claude Managed Agents server accepts for an email address in its settings: the part before the `@`, the `@`, and the domain, with no display name. `alerts@example.com` fits the format, and `Alerts <alerts@example.com>` doesn't. The server logs `must be one plain email address` for a value that breaks the rule. Rewrite the address in the plain form and restart the server.